Oskar builds an admin dashboard that lists his company's Model Context Protocol (MCP) servers. He wants to show which protocol editions each server accepts before any real work is sent, rather than learning it from a rejected call.

SEP-2575, an MCP proposal created on 2025-06-18, offers an alternative to inline negotiation, where a client sends its preferred version and retries after an error. A client MAY call `server/discover` first, before any other request:

```ts
export interface DiscoverRequest extends Request {
  method: "server/discover";
  params?: {};
}
```

The result includes `supportedVersions`, an array of version strings, and the client should choose one of them for later requests. Servers MUST implement this method, while calling it is optional for clients. SEP-2575 is Final and kept as a historical record, so Oskar checks the current MCP specification before shipping.